A `user.message` event seeds a Claude Managed Agents (beta) session with text when it is placed in `initial_events`, the list sent at creation. Its `content` is an array of blocks. In this Python SDK code, `agent` and `environment` already exist, and the loop prints the seeded text.

```python
seeded_session = client.beta.sessions.create(
    agent=agent.id,
    environment_id=environment.id,
    initial_events=[
        {
            "type": "user.message",
            "content": [
                {"type": "text", "text": "List the files in the working directory."}
            ],
        },
    ],
)
for event in client.beta.sessions.events.list(seeded_session.id):
    if event.type == "user.message":
        for block in event.content:
            if block.type == "text":
                print(block.text)
```

Amazon Bedrock requires changes to most standard session samples.